**After the mouse button has been pressed and held in Claude's browser toolset, which tool lets go of it?**

That job belongs to `left_mouse_up`. In the browser toolset of the Claude Messages API, this tool takes an input of type `BrowserLeftMouseUpInput` and releases the left mouse button at a viewport coordinate, that is, at a point in the browser viewport. It is the counterpart of `left_mouse_down`, which presses and holds the left button at a coordinate, and the two are paired to perform a custom drag. A call to it appears as a tool use block with `name: "left_mouse_up"` and `toolset_name: "browser"`.